Four observations serve as a fast test of a Zoom Probe SDK integration before deep debugging. A developer watches for a permissions prompt that shows up and resolves as expected, looks for the expected microphone, speaker and camera among the listed devices, confirms that the video diagnostic renders to the chosen target, and confirms that both stats and a final report come out of the network diagnostic. The Probe SDK 5-Minute Preflight Runbook in the Zoom plugin calls these its Quick Probes.